Quality reports for a pharmacology flashcard maker record which model wrote each card. The Python service requests Claude Fable 5.2 (`claude-fable-5-2`) with `claude-opus-4-8` as backup, and it counts handovers by looking for `"fallback"` blocks in `response.content`. The totals come out too low.

With server-side refusal fallbacks, the beta Claude API feature (`server-side-fallback-2026-07-01`) that re-runs a policy-declined request on another model, sticky turns are served by a fallback model yet carry no fallback block. The signal that covers them is a `"fallback_message"` entry in `response.usage.iterations`. It must be paired with `stop_reason`, because the fallback model can itself refuse:

```python
fallback_ran = any(
    entry.type == "fallback_message" for entry in response.usage.iterations or []
)
if fallback_ran and response.stop_reason != "refusal":
    print(f"Served by {response.model}")
```

When both conditions hold, `response.model` names the serving model.